**After going adaptive on Claude Sonnet 4.6, some replies arrive without any thinking block and my parser crashes. Bug?**

That is normal behavior, and the parser needs updating. Under extended thinking (`"enabled"` plus `budget_tokens`), Claude thinks at the start of every assistant turn, so code could count on a thinking block. Under adaptive thinking (`"adaptive"`), Claude thinks only when the request calls for it, and some responses contain no thinking.

Select content by each block's type and make no assumption about position. In the Python SDK:

```python
client = anthropic.Anthropic()

response = client.messages.create(
    model="claude-sonnet-4-6",
    max_tokens=16000,
    thinking={"type": "adaptive"},
    output_config={"effort": "high"},
    messages=[{"role": "user", "content": "What is 25% off $120?"}],
)

for block in response.content:
    if block.type == "text":
        print(block.text)
```

The loop prints the answer whether or not thinking came first.